# Two layouts for adding plugins in Claude's Organization settings, compared

Owners of Claude Team and Enterprise organizations add plugins for claude.ai and Cowork in **Organization settings**, where the controls depend on the layout. One layout has a **Plugins & skills** page with tabs, and its button is **Add**. Another has a **Library** group of separate pages, and the button on its **Plugins** page is **Add plugins**. An earlier third layout, with a **Skills** page beside **Plugins** and **Marketplaces** pages, can differ from both and isn't covered here.

| What you want to add | **Plugins & skills** > **Add** | **Plugins** > **Add plugins** |
| :- | :- | :- |
| A plugin zip | **Upload a plugin** | **Upload a file** |
| A skill | **Upload a skill** or **Create a skill** | **Upload a file**, for a skill file |
| A plugin written in the browser | **Create a plugin** | **Create a plugin** |
| A plugin marketplace repository with your plugins | **Sync from GitHub** or **Sync from GitLab** | **Sync from GitHub** or **Sync from GitLab** |
| One of Anthropic's catalogs | **Add marketplace** | **Browse Anthropic sources** |

**Add marketplace** exists in both layouts but in different places. It is an entry in the **Add** menu on **Plugins & skills**, while organizations with the **Plugins** page find it on the **Marketplaces** page.

In either layout, an added marketplace is listed under **Marketplaces**, and the plugins it supplies show up on the **Inventory** tab or the **Plugins** page.

From that list you control each plugin's availability, which decides whether members see it, may install it, receive it automatically or have to keep it on. Look for **Audience** in the table, **Default access** in the row menu, and **Group access…** when setting it for an Enterprise user group.